One invalid event is enough to prevent a Claude Managed Agents session from being created at all. The platform does not accept part of a seed list: either every event passes, or the whole create request is turned down and there is no session afterward. A developer who hits this corrects the failing event and submits the create request again. The behavior is the all-or-nothing validation applied to `initial_events`.